**Q: We have a few old subsidiaries that do nothing anymore. Will the corporate-legal plugin's entity health audit say anything about them, or just ignore them?**

A: It flags them, provided they are marked `dormant` in the tracker. The health audit (`--audit`) of the entity-compliance skill in Anthropic's claude-for-legal repository raises each dormant entity for review with the question of whether it should be dissolved. The skill's reasoning is that carrying dormant entities costs money, in annual fees and registered agent fees, and creates ongoing compliance obligations.

A dormant entity whose `formation_date` is older than 5 years gets a further flag as a dissolution candidate. Separately, any entity that is missing a `formation_date` is flagged as a data gap.